**"Make a slide from this week's drug-response data" feels like one task to me. How would you even divide that up?**

AI Fluency for Scientists (beta), a Claude Academy course, uses nearly that job as its example: "Turn this week's measurements of how the cells responded to the drug into one slide for lab meeting." It pulls the job apart into four steps.

1. **Clean the data.** Background readings are subtracted, and samples that failed are removed.
2. **Run the statistics.** Each dose of the drug is compared with the untreated cells.
3. **Make the figure.** The data are plotted and the significant differences are marked.
4. **Draft the slide.** A title, the figure and three lines of text are put together.

The one-sentence version says nothing about what to do first or how you would know it went right.